**Finding a missing project in Claude**

A project that seems to have disappeared may be listed under a different tab. Anything you created yourself appears under "Your projects." A project that another member shared with your organization shows up under "Organization." The third place to look is "Shared with you." All three tabs belong to the Projects page in Claude, found at claude.ai/projects, so look through each one.